The Claude for commerce shopping agent, part of an open-source blueprint for commerce agents on Claude, has five skills that load on demand: search and discovery, purchase research, planning toward a goal, customer care, and memory and personalization. Rules that the agent needs on most turns are not kept in skills. Grounding, cart and checkout semantics, and presentation are examples, and they sit in the system prompt.